The Files API and the session sandbox are the two stages by which Claude Managed Agents, a beta feature, receives files. First, the developer uploads a file through the Files API, which stores it and returns an ID. Second, the developer mounts that uploaded file in the sandbox of a session, the environment where the agent works. After mounting, the agent can read and process the contents. Amazon Bedrock differs, since sessions there get files without the Files API.